**When a tool with a top-level combinator goes missing**

Merging branches doesn't always rescue a Model Context Protocol (MCP) tool that puts `anyOf`, `oneOf`, or `allOf` at the top of its input schema. Claude Code drops such a tool rather than merging it if either condition holds: no schema acceptable to the Claude API can be produced, or feature flag fetching is enabled and the flags are still outstanding. To find out which reason applied, read the log that Claude Code writes under `claude --debug=mcp`.